**Carrying MCP routing data without touching the URL**

A value containing `/`, `?` or `#` needs encoding inside a URL, and a very long one can run into URL length restrictions. An HTTP header has neither problem. Headers also leave the Streamable HTTP endpoint structure as it is, ease support for several MCP versions, and work with every widely used network load balancer. Those points favored mirroring request data into headers such as `Mcp-Method` over path encoding in SEP-2243, a Model Context Protocol proposal created 2026-02-04 that is now Final and preserved as a record of the accepted design.